`created_at_gte` and `created_at_lte` are optional String arguments of the `anthropic_beta_memory_stores` data source in the Anthropic Terraform provider. Setting `created_at_gte` returns only memory stores created at or after the given time. Setting `created_at_lte` returns only those created at or before it. Both bounds are inclusive, so a store created exactly at either time is returned.

```hcl
variable "start" {
  type = string
}

data "anthropic_beta_memory_stores" "recent" {
  created_at_gte = var.start
}
```